Oskar's company routes model traffic through its own LLM gateway, whose address he exports as `ANTHROPIC_BASE_URL`. He wakes a Claude Code background session from a different folder, and where Claude's reply should be he finds a message that starts:

```text
No LLM gateway: a gateway set in your shell isn't passed to a session opened from another folder.
```

The session never received the gateway's address, so its requests fail. This happens when a background session is dispatched, woken or restarted from a folder other than the one named in the message while `ANTHROPIC_BASE_URL` points at the gateway. The message also gives the session's ID and suggests running `claude respawn` from the named folder, or setting the gateway in a settings file's `env` block.

Before v2.1.302, the same problem appeared as a sign-in error like `Not logged in · Please run /login`, with no folder named.